**Showing a table in the conversation instead of plain text**

A front-end contractor named Leila is tired of her email assistant pasting transaction lists as text. She wants a real, sortable table to appear inside the chat, and she needs a signal from the server that says when to draw it.

For the TypeScript email agent demo in `anthropics/claude-agent-sdk-demos`, the UI State and Components Specification defines that signal. The document is a design spec, so it describes intended behavior. Components there are React components that render stored UI state in the chat interface. Once a component instance is registered, the server sends this WebSocket message to the client:

```typescript
{
  type: 'component_instance',
  instance: ComponentInstance,
  sessionId: string
}
```

Leila's client should handle `type: 'component_instance'` by rendering `instance` in the chat. The message also carries a `sessionId` string alongside the instance.